**Claude Tag memory: scope and control**

Claude Tag memory is the context that Claude keeps while working in Slack. It is held per channel and per workspace. Owners in the organization can view that memory, edit it and delete it. Claude builds this context by remembering relevant information from the channels it is in. Claude Tag is the integration where teammates tag @Claude in Slack to hand it tasks, and it is available in beta on Team and Enterprise plans.